**Code review: offering two Opus versions in Claude Code on Amazon Bedrock**

The goal of the change is to let developers pick Claude Opus 4.7 or Opus 4.6 in the `/model` picker, each through its own application inference profile. The submitted launch script:

```bash
export ANTHROPIC_DEFAULT_OPUS_MODEL='arn:aws:bedrock:us-east-2:123456789012:application-inference-profile/opus-47-prod'
claude --model opus
```

**Comment 1: the variable can't carry two versions.** Each `ANTHROPIC_DEFAULT_*_MODEL` variable configures a single inference profile for its model family, so this line has no room for Opus 4.6. Use `modelOverrides` in the settings file instead:

```json
{
  "modelOverrides": {
    "claude-opus-4-7": "arn:aws:bedrock:us-east-2:123456789012:application-inference-profile/opus-47-prod",
    "claude-opus-4-6": "arn:aws:bedrock:us-east-2:123456789012:application-inference-profile/opus-46-prod"
  }
}
```

A developer who selects either version in `/model` then has Claude Code call Amazon Bedrock with the ARN mapped to it.

**Comment 2: the ARN pin gets no update prompt.** Claude Code checks model access at startup, but it doesn't check or prompt for a pin that points to an application inference profile ARN, because the administrator manages it. Pins in the `env` block of managed settings are skipped too. On v2.1.354 or later, so are pins in the `env` block of project settings, local settings, or `--settings`.

**Comment 3: `--model opus` pins nothing.** Starting on a specific Sonnet or Opus version pins the matching alias to that version for the session and skips the startup check for the default it replaces, although an alias that is already pinned keeps its version. An alias such as `opus` doesn't have that effect. Neither does a model ID that Claude Code doesn't recognize, such as an application inference profile ARN passed to `--model`.